Say an integration retrieves a Claude API user profile to check for a restriction or ban and finds neither `enforcement_status` nor `enforcement_actions` in the response. It then lists profiles with `enforcement_status[]` and gets a `400`. Both symptoms point to the request's `anthropic-beta` header. If the header has `user-profiles-2026-09-04` or an earlier user profiles beta, take that beta out of the request to get the two fields.